**Remove** is the control that undoes an import in Claude Desktop on third-party (3P). It appears next to each import under **Import history** in **Settings > Import & export**. The action can't be undone. It deletes the sessions that the import brought, together with anything the user added to those sessions since. It can also delete the projects that the import made and the designs and slide decks that the import brought.